A game studio's build engineer, Tomás, has a Claude Code task that hangs whenever he opens it, and his habit is to hunt for the process ID and kill it by hand.

Claude Code has a built-in restart for an unresponsive background session. In agent view, where each background session has a row, he presses `Enter` on the same row a second time. Claude Code then stops the stuck process, restarts the session and resumes the saved conversation. Until that second press, nothing is stopped.

From the shell, `claude attach <id>` prints "Session isn't responding" and exits, so the restart takes two commands:

```bash
claude stop <id>
claude attach <id>
```

Neither route applies to a row running a shell command, which Claude Code never restarts for him because the command would run again.